**We have dozens of repos and I really don't want to run setup on each one. How do we get the Claude Code GitHub Action across the whole GitHub organization?**

Quick setup (`/install-github-app`) and manual setup of the Claude Code GitHub Action each handle a single repository, so an organization rollout works differently. Install the Claude GitHub App one time at the organization level, and pick either all repositories or a selected list. Put the authentication secret in an organization-level Actions secret, which saves every repository from holding its own copy. For the workflow itself you have two options: add the workflow file to every repository that should run the action, or write the job once as a GitHub reusable workflow that each repository calls.